A brewery-software vendor turns fermentation logs into batch notes with Claude for ninety craft breweries. Its developer has started a spreadsheet with one identity per brewery and wonders whether all those rows are needed.

On Claude Platform, Enterprise Frontier Safeguards (EFS) lets one user profile stand for the whole application when two things are both true. The vendor answers No to the question about its end users, and the vendor itself holds the key and bucket. Meeting only one of the conditions isn't enough for this path.

The profile is then tied to that setup: the vendor uses it with that key and bucket and with no others. It also needs Anthropic's approval for the whole application. If the vendor reached Claude through a cloud platform, including Claude Platform on AWS, it would ask its account team before creating any user profile.